**`starting_at` and `ending_at`: format and bounds**

`starting_at` and `ending_at` set the range of a query to Claude Platform's beta Usage and Cost Analytics API. Both are RFC 3339 timestamps with a UTC offset, for example `2026-09-01T00:00:00Z`. The range includes `starting_at` and excludes `ending_at`. Two lower bounds apply to `starting_at` at once: it can't precede January 1, 2026, and it must fall within the last 456 days.